A platform lead has five projects that all talk to Model Context Protocol (MCP) servers and must decide how each signs in: a nightly cleanup task, a deployment pipeline, a link between two backends, an always-on queue worker, and a desktop assistant for staff.

Four of them suit the MCP OAuth Client Credentials extension, which authenticates programs without a user:

- background services calling MCP tools on a schedule or in response to events (the cleanup task)
- CI/CD pipelines invoking MCP servers in automated build, test or deployment workflows
- server-to-server integrations with no end user
- daemon processes or long-running workers that need persistent access to MCP resources (the queue worker)

The desktop assistant is different. A human user there should explicitly authorize access, so it belongs on the standard MCP authorization flow.